A runaway background process could fill a disk with output, so Claude Code 2.1.77 started killing any background bash task once its output passes 5GB. That version also handled a sandbox need: opening read access again inside a region already covered by `denyRead`. The filesystem setting it added for such exceptions is called `allowRead`.